A reporter writing a follow-up piece on Lake Tahoe needs to know when the phone company committed to pulling the old cable out and how long the job took. Anthropic's case study on the Tahoe Lead Removal Project sets out the sequence. In September 2024, just days after receiving their first regulatory authorization, AT&T announced plans to proceed with removal. Two months later, in November 2024, AT&T completed the physical removal of over six miles of lead cable, and the work itself took less than two weeks. The case study describes this as ending a 70-year environmental issue. A reporter quoting that phrase should attribute it to the case study, which dates the cables' installation to 1955.